Sofia tests web forms for an online shop. Her team's project settings used to switch on Claude's browser integration for everyone, but after an update it stays off when she opens the repository.

The cause is a change in Claude Code 2.1.290: a project's settings files can no longer turn on Claude in Chrome. Sofia has three ways to enable it herself. She can pass the `--chrome` flag at launch, type `/chrome` in a session, or turn it on in her user settings.

```bash
claude --chrome
```

Her longer test runs also gained some room in the same release. A Claude in Chrome `browser_batch` call now gets 90 seconds, up from 60, before it is reported as timed out.